People using Claude Desktop on 3P can be signed in to a managed MCP server automatically, skipping the Connect button, when two things hold: the identity provider can sign them in without showing a prompt, and the account carries the same user name or email address they have in Claude. If a prompt would be needed, they press Connect themselves, and `main.log` explains any failure. The boolean that turns this on is `oauth.autoConnect` in the server's `managedMcpServers` entry.